A buyer's choice among supplier bids needs a written trace, made after the buyer has seen the bids compared. In Anthropic's claude-for-manufacturing plugin (repository anthropics/claude-plugins-official), the `supplier-quote-request` skill waits until the comparison was on screen and the buyer has named the chosen bid, then writes a single entry for that decision. The rule behind this timing is the *Supplier send and selection* gate in `approval-gates.md`. The entry itself is called the selection record, and the plugin's supplier-bid contract defines its shape.